Anthropic's Terraform setup file, `customer-bucket-setup.tf`, builds the AWS side of a customer-held bucket for Enterprise Frontier Safeguards (EFS) on Claude Platform. Applying it creates a single Amazon S3 bucket that holds retained data, transcripts and review files, the KMS key that encrypts that bucket, and seven IAM roles that Anthropic uses. The published copy in Anthropic's documentation exists so that you can read the policies. It contains `o-xxxxxxxxxx` in place of Anthropic's AWS organization ID and must not be deployed. The version to apply is the one that the Claude Console provides.